**When a Claude Tag credential edit needs the secret again**

Editing a setting in `auth`, or widening a Claude Tag Bundle credential so that it matches requests it previously did not, requires the secret in the request. The edit is all or nothing, so one refused field prevents the others from being saved. Fields not sent retain their values, and the identifier survives the change. Credentials with `read_only` set to true are edited in claude.ai instead. These are the rules of Update Bundle Credential in the beta API:

```
POST /v1/organizations/claude_tag/bundles/{bundle_id}/credentials/{credential_id}
```